**Settling a cease-and-desist dispute through a business deal**

A license, a coexistence arrangement or a rebranding timeline can sometimes end a dispute opened by a cease-and-desist letter. Pursuing one starts with a holding letter and a negotiation track, and it takes time. Settlement communications need care, because a label alone does not bring protection under FRE 408 or a state equivalent; substance and context do. This is how option B, "Negotiate," is described in the cease-desist skill of the ip-legal plugin in Anthropic's claude-for-legal repository.